**Walk me through the timing: subagent starts, then what?**

*Claude Fable 5.1 coding agent. I want the lead to stay productive during delegation.*

Here is the sequence:

1. The lead agent calls your tool that starts a subagent.
2. That tool returns immediately, without holding on until the subagent's work is done, which leaves the lead free to do something else.
3. Once the subagent's result is ready, your harness passes it back to the lead in a later `user` message.

Launch and delivery are separate events, then, and the result doesn't ride back on the launching call. Also give the lead a separate tool for waiting on a result. Claude Fable 5.1 will still often wait, even with this timing in place.